**Troubleshooting: 400 errors caused by custom tool names in Claude Managed Agents (beta)**

A custom tool is an entry with `"type": "custom"` in an agent's `tools` list, which your application runs when Claude requests it. Its name can cause a request to fail in three situations.

*Symptom: adding a new custom tool returns a 400 error.* Check the name. A new custom tool may not begin with `mcp__` or `ant__`, and it may not duplicate a built-in agent tool name: `bash`, `read`, `write`, `edit`, `glob`, `grep`, `web_fetch`, or `web_search`. Pick a different name. If your tools cover several services or resources, a resource prefix such as `db_query` or `storage_read` is a good replacement, because it keeps Claude's choice of tool unambiguous as you add more.

*Symptom: an existing agent won't accept an update.* The agent may already hold a custom tool whose name begins with `ant__`. Such an agent takes an update only when the update includes `tools` (`Tools` in C# and Go) and that name is absent from it. Rename or delete the tool in the next update you send.

*Symptom: creating a session returns a 400 error.* Look for an `ant__` custom tool in three places:

1. The session's own agent, after any overrides are applied.
2. Any agent in the `predefined_agents` list of `subagents`.
3. Any agent in the `predefined_agents` list of `workflows`.

That list is called `predefinedAgents` in Java and PHP, and `PredefinedAgents` in C# and Go. One such tool in any of these places is enough for the new session to be refused. Sessions created earlier are not affected.